Dynamic filtering, where Claude's web search results are trimmed by code, runs search from inside code execution without the developer declaring that tool. On `web_search_20260209` and later, `allowed_callers` defaults to `["code_execution_20260120"]`, and the API provisions the code execution for the request automatically. With a supporting model such as `claude-opus-5-6`, this Python list is enough:

```python
tools=[{"type": "web_search_20260209", "name": "web_search"}]
```

Code execution calls made this way add no charge beyond standard token costs.